**Q: I review a lot of proposals and distrust self-assigned scores. What backs up the ratings in the bio-research plugin's impact self-assessment?**

In the Impact Assessment Document from the Optimization Function Selection skill in Anthropic's bio-research plugin, each of the project's two evaluation axes is scored Low, Medium or High. Every score needs three kinds of support: evidence giving specific reasons, examples of comparable projects or benchmarks, and key PubMed papers that inform the assessment. An overall yes-or-no check then asks whether the project scores on at least one axis, whether it has strong justification, and whether it aligns with the user's values. Finally, a two-axis plot marks the project with a star and includes reference projects for context.